`deploy-managed-agent.sh` is the script that deploys a managed-agent template from Anthropic's `anthropics/financial-services` repository. It is run from the `managed-agent-cookbooks` directory with the slug, or short name, of a template:

```
../scripts/deploy-managed-agent.sh <slug>
```

The script does three things: it uploads the skills, creates the leaf workers (the subagents that the main agent calls), and sends `POST /v1/agents` with the resolved config. Every template that it deploys comes with a `steering-examples.json` file and with its own README, which covers that agent's security tier and handoffs.